**Does the Zoom plugin for Claude have anything for teams building the same video product on several native platforms?**

Yes. The Zoom plugin, a partner-built Claude plugin in Anthropic's knowledge-work-plugins GitHub repository, includes a use-case guide titled "Native Video SDK Multi-Platform Delivery". Its stated goal is to ship one product experience across four platforms: Android, iOS, macOS, and Unity. The guide names three things to keep aligned across those platforms during delivery, which are token auth, session behavior, and upgrade policies. The plugin as a whole is meant for planning, building, and debugging Zoom integrations, and this guide covers the case where one Zoom Video SDK product has to behave the same way on each platform.